Project memory gives each Claude project its own store of remembered context. While working in a project, Claude uses that project's memory alongside memory from chats outside of projects, but not memory from other projects. New memory is saved to the project, and if the user has memory turned on, Claude can reference it in chats outside of projects too. Turning off "Use account memory" under Memory on the project's page keeps the project's memory fully separate.